**`eager_input_streaming: true`: the guarantee it removes**

On a streamed Claude API request, `eager_input_streaming: true` tells the server not to buffer a user-defined tool's input parameters. Without that buffer the API performs no validation and no coercion of the parameter. The flag does not create malformed input. Under the buffered default, the server would have handed over the same broken parameter as one string value, so the flag relocates the failure to client code. One exception applies: on Claude Opus 5.6 and Claude Sonnet 5.6, a tool that also sets `strict: true` is still checked, and its input can arrive all at once at the end.